**Is there a way to step out of a client matter in the ai-governance-legal plugin without closing it? I assumed closing was the only option.**

Closing isn't required. The matter-workspace skill in Anthropic's claude-for-legal repository has a `none` subcommand for detaching from whatever matter is active and working at practice level only:

```
/ai-governance-legal:matter-workspace none
```

It changes the `Active matter:` line in the practice-level CLAUDE.md, the plugin's practice profile, to `none — practice-level context only`. The skill instructs Claude to confirm this with you. By contrast, `close` moves a matter's folder into `matters/_archived/`, whereas `none` is described only as setting that one line.